# Decision guide: what the Common Room account-research skill does with each kind of question

The Common Room plugin's account-research skill sends Claude down different paths depending on what the user asks about a company.

**The user wants the full picture.** Produce the Account Overview: Snapshot (2–3 sentences), Key Details, CRM & Ownership, Scores as raw values or percentiles, Signal Highlights (the 3–5 most important, dated), Top Contacts (top 5, with new arrivals and departures flagged), RoomieAI Research, and Recommended Next Steps (2–3 specific actions backed by signals).

**The user asks for a judgment, such as "Is Stripe a good fit?"** Fetch the data, then set the account's size, industry, tech stack and hiring against the ICP (who the user's company sells to) from the company context. Point out timing signals: funding, trial status, a spike in activity. For every conclusion, name the returned values it rests on.

**The user asks who is on, or missing from, the buying committee.** Run five steps in order: list known contacts through `commonroom_list_objects` with title, Spark persona, scores and recent activity; map them to roles; name the gaps; find candidates for each gap; save the chosen ones. Deliver a role map table (Role, Contact, Title, Engagement, Source of role), then Gaps and Candidates.

**Common Room's data is thin, or the user wants news or external context.** With few properties, no activity and no scores, or on such a request, search `"[company name]" news` over the last 30 days for funding, acquisitions, launches and executive changes. If Common Room returned rich data and the user made no such request, skip the web search.